**Tool results belong in the per-task token count**

Take a two-request loop on Claude Sonnet 5.5: the model generates 3,000 tokens, the client appends a 4,500-token tool result, and the model generates 2,000 more. The task's spend is 9,500 tokens, not 5,000. Anyone measuring usage to choose a task budget (Claude Messages API beta, header `task-budgets-2026-03-13`) needs both parts. The tool-result portion is added separately by the developer. The generated portion, made of text, thinking and tool calls, comes from summing `usage.output_tokens` over all requests in the loop.